**Q: Enterprise Data Controls vs. Enterprise Frontier Safeguards: same thing with two names?**

They are different, mainly in where your Sealed Safety Data is stored. Enterprise Frontier Safeguards (EFS), which is in beta, writes that data to storage you own, and that is why EFS is Zero Data Retention (ZDR). A workspace with Enterprise Data Controls remains on Anthropic-managed storage, where Anthropic stores encrypted copies of its prompts and responses.

Staying on Anthropic-managed storage still leaves you some options. On Claude Platform, Enterprise Data Controls lets you use a customer-managed key and turn off Anthropic Human Review, both of which add control over your data.